Marisol, a grant writer on a Team plan, noticed that one Claude model seemed to hold much more material in one app than in another. She had assumed that choosing a model settled the question of how much text fits. It does not. On paid Claude plans (Pro, Max, Ultra, Team and Enterprise), the context window, meaning the amount of content Claude can take in during a conversation, measured in tokens, depends on two things: the model, and whether she is chatting with Claude, using Claude Code or using Claude Cowork. Claude Opus 4.6 shows the spread clearly. It has 500K tokens in chat and 200K tokens in Claude Cowork. In Claude Code it reaches 1M tokens by selecting `claude-opus-4-6[1m]` with `/model`, and on Pro that option requires usage credits to be enabled.